`current_term_end` is the register field from which the renewal-tracker skill, in Anthropic's claude-for-legal commercial-legal plugin, computes cancel-by dates; `initial_term_end` is stored only for the record. When the cancel window passes and no notice was given, Claude is told to prompt:

> This contract auto-renewed on [date]. Update the register: new `current_term_end` is [date + renewal period], new `cancel_by_effective` is [computed], new `send_by_effective` is [computed]. Confirm?